Every morning Rafael tells Claude Code to stop asking about the same deploy command, and every morning the question is back. The command has an access token typed directly into it.

Claude Code 2.1.323 (November 12, 2026) changed what "don't ask again" does in two cases. That choice creates an allow rule, a permission entry that lets a matching action go ahead. The rule lasts for the current session only, and isn't saved, when:

- it looks like it holds a secret, or
- it would be saved to a `settings.local.json` file that git tracks.

Rafael's command falls under the first case, so his approval holds until the session ends and then disappears. A colleague who sees the same symptom with a harmless command should check the second case: whether the repository has its `settings.local.json` under git's tracking.